**Q: Aren't Claude Code channels and Remote Control basically the same thing? Both seem to reach the session on my machine.**

They both work with a local Claude Code session, but they serve different purposes. With Remote Control, you drive the session yourself from claude.ai or the Claude mobile app, for example to steer in-progress work while away from your desk.

Channels forward events from non-Claude sources into the session. Those can be chat messages from Telegram, Discord, or iMessage, or webhooks from CI or an error tracker. Channels are a research preview, and events only arrive while the session is open.

Pick Remote Control to operate the session from your phone or browser, and channels to have outside events pushed into it.